Showing Claude's text on the console while it is generated means keeping only the stream events that carry text. With the Claude Java SDK, filter first for content block deltas, then for the text inside them, using `contentBlockDelta()` followed by `delta().text()`. If the finished message is wanted too, insert `.peek(accumulator::accumulate)` with a `MessageAccumulator` before the first `flatMap`, where every event still passes by.

```java
// streamResponse comes from client.messages().createStreaming(params)
streamResponse.stream()
    .flatMap(event -> event.contentBlockDelta().stream())
    .flatMap(deltaEvent -> deltaEvent.delta().text().stream())
    .forEach(textDelta -> System.out.print(textDelta.text()));
```